**Self-check: reviews and proven domains**

Five questions on changing a published Sign in with Claude OAuth app (beta) in the Claude Console. A proven domain is one whose control you've demonstrated, for example with the DNS TXT record that the Console supplies.

**1. You proved `example.com` last year. Must you prove `auth.example.com` now?**
No. Proof doesn't lapse, and it reaches the domain's subdomains.

**2. The homepage is on proven `example.com`. You add a redirect URI (the address the browser returns to after sign-in) on `auth.example.com`, then one on `example.org`, which is proven but unrelated to any registered URI. Which starts a review?**
Only the second. A new URI escapes review when it falls under the same proven domain as the homepage or a registered redirect URI. Any other domain triggers one. Both additions require the URI and the homepage to be on proven domains.

**3. The homepage's domain isn't proven. Can you send a change for review?**
Only when the change consists solely of removing the homepage or the logo. Anything else needs the homepage on a proven domain first. Removing the homepage's hostname limits sign-in to test users.

**4. Who is less affected by change reviews?**
An organization that Anthropic invoices needs no review for its changes. With an app restricted to your Console organization's members, those members can sign in while a change is being reviewed.

**5. Your default workspace is in the EU. How do you submit a change?**
Contact Anthropic support. In that setup the Console is unable to send either an app or a change for review.